The first captured call to a seed supplier's Claude approval service has no signature on it, and the developer's lookup of `webhook-id` throws an error. He assumes that his reverse proxy is stripping headers.

Another explanation comes first. With Inference hooks, offered only to Claude Enterprise organizations, Anthropic posts requests called frames to an AI security server that answers allow or deny. The `webhook-*` signature headers are included only once the organization has a signing secret. Without a secret, they are absent.

If all he wants for now is a value to log with each decision, the JSON body has one. The `request_id` field is an opaque identifier for correlating a single frame, and it equals the `webhook-id` header. For a body containing `"request_id": "req_abc123"`, that header reads `req_abc123`. Signature verification still has to be in place before enforcement.